**Where skills and input files live for a Bedrock agent**

Folders and files for an agent come from one of two places in the Claude Managed Agents beta on Amazon Bedrock: the session's sandbox, or Amazon S3 if the sandbox is AgentCore Runtime. Skills follow this rule, because they are folders that you supply; Bedrock has no prebuilt ones. Session inputs follow it too, since a new session names the files and folders in the sandbox or in S3 buckets. This arrangement stands in for the Skills API and the Files API, neither of which is available on Bedrock.